A game studio's build engineer sees that a running, sandboxed build needs one more output folder. He sends an updated config to the live process, yet writes to the folder are still refused.

Anthropic's Sandbox Runtime (srt) can take new configs during a run through `--control-fd`, but filesystem rules cannot change once the command is running. They are already in the seatbelt profile on macOS, the bubblewrap argv on Linux or the ACEs on Windows.

Three other things are fixed as well. The credential masks were built when the command was wrapped. The running proxy servers captured `network.parentProxy`, and whether TLS is terminated at all, when they started. Live updates do reach settings that are read per request, such as `network.allowedDomains`. For the folder, the engineer adds it to `allowWrite` in the settings file and starts the build again.